**Q: Chicken-and-egg problem: I'm the first admin for our Claude for Government tenant and single sign-on isn't connected yet. How am I supposed to log in?**

Use an emailed link. In a browser, go to your agency's Claude for Government address followed by `/gateway`. The sign-in page there can email you a single-use sign-in link, which is how the first administrator gets in before single sign-on is connected.

That `/gateway` address is also where the admin portal lives, so do this in the browser and not in the Claude Desktop app. Once you're signed in, start with the setup wizard. Roles and administrative settings aren't copied from Claude for Government Web, so your administrators configure the portal themselves.